**`?` in the Claude Code prompt**

`?` toggles the shortcut help panel in an interactive Claude Code session, on the condition that the input is empty. Because it is a toggle, the same key both opens and closes the panel. When the input already contains text, `?` has no special role and Claude Code inserts the character, so a question typed into the prompt can end with a question mark as usual.